# Lab Notebook: A Status Probe for Three Cloud Endpoints in Java

**Goal.** Send a request to each endpoint our team is evaluating and compare HTTP status codes, using the Anthropic Java SDK.

**Entry 1, targets.** Two targets are on Amazon Bedrock, and one artifact, `com.anthropic:anthropic-java-bedrock`, covers both. The endpoint name picks the class: `bedrock-mantle` takes `BedrockMantleBackend`, while the `InvokeModel` API on `bedrock-runtime` takes `BedrockBackend`. The third target, Microsoft Foundry, needs `com.anthropic:anthropic-java-foundry` and `FoundryBackend`. All three classes can be created with `fromEnv()` or `builder()`. Both artifacts went into the build next to `anthropic-java`.

**Entry 2, clients.** Each backend goes to `.backend()` on the client builder.

```java
AnthropicClient mantle = AnthropicOkHttpClient.builder()
    .backend(BedrockMantleBackend.fromEnv())
    .build();

AnthropicClient runtime = AnthropicOkHttpClient.builder()
    .backend(BedrockBackend.fromEnv())
    .build();

AnthropicClient foundry = AnthropicOkHttpClient.builder()
    .backend(FoundryBackend.fromEnv())
    .build();
```

**Entry 3, first attempt.** I called `client.messages().create(params)` and got a `Message`, the typed reply. For the status, the SDK's route is `withRawResponse()`, which can precede any HTTP method call and gives access to the status code, headers and raw body. The return type changes to `HttpResponseFor<Message>`.

```java
int probe(AnthropicClient client, MessageCreateParams params) {
    HttpResponseFor<Message> response =
        client.messages().withRawResponse().create(params);
    return response.statusCode();
}
```

**Entry 4, next run.** The probe currently discards everything except the `int`. The same response object has `headers()`, which returns a `Headers` object, and `parse()`, which returns the deserialized `Message`, so both can be added to the comparison.